A fitness-coaching app built on Claude Opus 4.1 has collected a stack of opt-in headers over time, and nobody remembers which ones still matter. The team wants a shorter request before moving to Claude Opus 5.6.

Claude Opus 5.6 needs fewer beta headers. What to remove depends on the starting model:

- From Claude Opus 4.5 or 4.1: `interleaved-thinking-2025-05-14`
- From Claude Opus 4.5, also: `effort-2025-11-24`
- From Claude Opus 4.1, also: `token-efficient-tools-2025-02-19` and `output-128k-2025-02-19`

The fitness app therefore drops three headers: the interleaved thinking one and the two listed for Claude Opus 4.1. Once a request uses no beta feature, it should go through the SDK's standard Messages method, which in Python is:

```python
response = client.messages.create(...)
```